**Supported upstreams for Claude apps gateway**

In Claude apps gateway, an upstream is the model provider to which the self-hosted gateway forwards Claude Code inference. An upstream can be any of these six:

- Amazon Bedrock
- Claude Platform on AWS
- Claude Models on Google Cloud (Anthropic managed)
- Google Cloud's Agent Platform
- Microsoft Foundry
- the Anthropic API

The gateway translates requests for each one and can fail over between them.